**`anthropic.tool_use` versus `anthropic.custom_tool_use`**

`anthropic.tool_use <name>` and `anthropic.custom_tool_use <name>` are the two tool span names in Claude Managed Agents OpenTelemetry traces, and they differ by who runs the tool. The first marks a tool that the API runs and sits inside the turn, as in `anthropic.tool_use bash` with `gen_ai.tool.name = bash`. The second marks a custom tool that the Anthropic SDK's session tool runner runs after the turn, as in `anthropic.custom_tool_use list_issues`. It is emitted only when SDK tracing is set up.